The request that triggers a compaction is a poor place for a change that invalidates the Claude prompt cache. Compaction stops a long conversation from carrying its whole history forward, but the triggering request still holds the full conversation and would write all of it to the cache again. The following request, the first after the compaction, is a natural break and the cheapest moment. One caution applies: on models that run the prefix check, editing the system prompt or `tools` can return a 400 error even there.